**`output_config` in a system message: where it works**

`output_config` on an empty system message changes `effort` mid-conversation on the Claude API while the prompt cache survives, provided the message follows the cached prefix in `messages[]`.

```json
{"role": "system", "content": [], "output_config": {"effort": ...}}
```

It is behind the beta `mid-conversation-output-config-2026-07-01`. The models are Claude Fable 5.2, Claude Mythos 5.2, Claude Fable 5.1, Claude Mythos 5.1, Claude Opus 5.6, Claude Opus 5.5, Claude Opus 5, Claude Sonnet 5.6, Claude Sonnet 5.5 and Claude Haiku 5.5, the last with thinking on only.